A café owner dreads setup forms that ask for details her accounting software already knows, such as where she trades and what money she bills in.

The smb-onboard skill in Anthropic's Small Business plugin is written to spare her those questions. Once the first accounting ledger connector (a link to bookkeeping software) is live, the skill tells Claude to read the organisation record in that ledger. This happens before the recipe runs, the recipe being the first real task that demonstrates the connection.

From that record Claude is to fill the three locale fields in the owner's profile without asking: country, currency and financial year end. The instruction is to "Take what the connector exposes." Connectors differ in what they return, so the skill keeps a fallback: when the record is missing a field, Claude asks the owner during the interview.